**I'm a PHP developer trying Claude Managed Agents for the first time, and the examples I've found are in other languages. How do I get to the agents API from my client object?**

With the Anthropic PHP SDK, the beta Managed Agents API for agents is reached like this:

```php
$client->beta->agents
```

It sits under `beta` because the SDK's Managed Agents support is in beta. The params are named `BetaManagedAgents*`, which means their names start with `BetaManagedAgents`. To get the exact classes and method signatures, open the GitHub repository `anthropics/anthropic-sdk-php` and search for that prefix. That gives you the real PHP names to use in place of the ones in the examples you found.